**Q: I registered `http://localhost:6276/oauth/callback` for the MCP Inspector TUI, which should be the same as the default. Why would the authorization server object?**

An authorization server treats `localhost` and `127.0.0.1` as different URIs, and redirect URIs must match the registered value exactly. The MCP Inspector TUI's OAuth callback listener defaults to:

```
http://127.0.0.1:6276/oauth/callback
```

Register that exact string. The port is deliberately fixed, because a pre-registered (static) OAuth client, a Client ID Metadata Document (CIMD) and an enterprise-managed identity provider (IdP) all need a redirect URI that is known in advance. Since the address stays the same, one registration keeps working across TUI sessions.